**Generating a Claude tool's schema automatically from sample JSON**

Sample JSON for a function's arguments can be turned into a schema for a Claude tool on Amazon Bedrock without writing the structure by hand. The developer pastes the data into a free online tool, which infers the schema from the sample values. One cleanup follows: `$schema` declarations that appear in the generated result are unnecessary and get deleted. The search phrase that finds these tools is "JSON to JSON Schema converter".